Nightly, a build engineer named Kofi has a Claude Code cloud scheduled task call a packaging tool. The schedule runs in his company's self-hosted environment, and the tool never starts its long job.

That tool needs MCP tasks, long jobs that a Model Context Protocol (MCP) server runs itself after accepting a call. Claude Code's cloud scheduled tasks in self-hosted environments are one case where calls run without tasks. Another is chats and Cowork sessions in organizations that have HIPAA or zero data retention enabled. These two are examples, and other cases may exist.

In such cases, a tool that needs tasks should be run from a Claude Code terminal session, so Kofi launches the packaging tool there. By contrast, cloud scheduled tasks that he creates himself and runs in Anthropic-hosted environments can get tasks through a claude.ai connector that supports them on protocol revision 2026-07-28.